**I just started a skeleton `marketplace.json` and the validator already prints two messages, about plugins and a description. Are these errors?**

Both are warnings from `claude plugin validate` about your Claude Code plugin marketplace file:

- `Marketplace has no plugins defined` appears when `plugins` has no entries. Add at least one.
- `No marketplace description provided` appears when the file lacks a top-level `description`. Add that field at the top level of the marketplace file.

An entry for `plugins` can look like this:

```json
{ "name": "my-plugin", "source": { "source": "github", "repo": "owner/repo" } }
```

Rerun `claude plugin validate .` in the marketplace directory afterwards to check that both messages are cleared.